**Q: We have Claude review contracts, and I've always assumed that telling it "you are a lawyer" is just decoration. Does giving it a role actually change what it finds?**

It can. Role prompting means giving Claude a specific role as context for the task. A reference answer in the Claude Cookbook guide "Retrieval augmented generation" (published July 2, 2024) says that using XML tags to supply a specific role context, such as General Counsel, helps Claude catch critical legal issues and risks in contract analysis that might otherwise be missed. Spotting those issues could save a company from significant risk.

For your reviews, name a specific role like General Counsel and provide that context inside XML tags. The claim dates from July 2024 and isn't tied to a particular model version.